**Q: Why does the product-legal setup ask about marketing copy, and what does it want to know?**

Part 3 of the cold-start-interview skill, in the product-legal plugin of Anthropic's claude-for-legal repository, feeds the `/marketing-claims-review` skill. Claude asks three things. One is who reviews marketing copy: product counsel or a separate marketing legal function. Another is whether comparative claims such as "faster than X" are allowed, discouraged or banned. The last is the substantiation standard, meaning whether claims need data before they ship or whether "we think so" is okay. Your substantiation standard and your posture on comparative claims drive how `/marketing-claims-review` flags marketing copy.